Priya runs a small online bookshop and has just rebuilt its account system. Before launch she wants to confirm that new customers receive their welcome verification message, that the one-time code for logging in shows up, and that a forgotten password can be reset, all without filling her own mailbox with test accounts.

Proxy Mail QA, a plugin listed in the Claude marketplace, is made for this job. It provides test inboxes for four kinds of email that an app sends: sign-up emails, login-code emails, magic-link emails (messages containing a link that signs the user in) and password-reset emails. Those categories match what Priya needs to check on her shop. The plugin's marketplace page carries an "Add to Claude" button, which is where she would start.